A large, unexplained change from the previous pay period is the most useful warning available in a payroll review, according to Anthropic's small-business plugin, so Claude always runs that comparison. Individual problems get equally direct handling. An anomaly flag appears beside the employee it concerns instead of disappearing into a summary, and the owner makes a separate decision for each person and each issue, with no batched sign-off. These instructions make up part of the plugin's payroll-prep skill.